**My teammate insists we need prompt text about workflow runs in addition to the `workflows` setting. Feels like saying the same thing twice. Who's right? (Claude Managed Agents, beta.)**

Your teammate. The two pieces do different jobs. The `workflows` setting gives the agent the ability to start a dynamic workflow run, and a line in the `system` prompt tells it when to use that ability. Don't turn workflows on without the line. An example:

```
Start a workflow run when a task involves hundreds of documents; handle smaller tasks without one.
```

Keep the line conditional, because every agent in a run uses tokens. Note too that the `multiagent_20261001` type enables workflows by default, so an agent of that type needs either such a line or `workflows: {"type": "disabled"}`.